The second database in a self-hosted Claude Managed Agents restore, the one whose name ends in `_restored`, starts out open: any PostgreSQL role can connect to a new database and read its live session text. Check whether the current database restricts `CONNECT` or has default privileges. If it does, apply the same settings to the second database right after creating it.